Investors using a fund research dashboard ask about annual reports, then open the report to check the answer. Right now the backend strips each PDF to one long string with a separate library before calling the model, and the page information is lost along the way.

Sending the PDF itself solves this. The Claude API citations feature has a PDF document type, best for PDF files with text content, and all active Claude models support it. The developer passes the report as a `document` block with `"citations": {"enabled": true}`. The API extracts the text and chunks it into sentences, so the separate library is unnecessary.

Each PDF citation reports page numbers, counted from 1, with an exclusive end page. One limit applies: Claude can't cite images, so a report that is only a scan with no extractable text can't be cited.